**If the OAuth scope is enabled in Zoom Marketplace, can I call a Zoom Apps SDK method without naming it in `config()`?**

No. Having the scope is not enough, because only capabilities listed in `config()` are available. That is one of four initialization rules given by the zoom-apps-sdk skill in the partner-built Zoom plugin, in Anthropic's knowledge-work-plugins repository:

1. `config()` must be called before any other SDK method.
2. Only the capabilities (the API names) passed to `config()` can be used.
3. Those capabilities must match the OAuth scopes set in Marketplace.
4. Check `unsupportedApis` in the response, the list of APIs the client version doesn't support, so the app can degrade gracefully.

```javascript
const configResponse = await zoomSdk.config({
  capabilities: ['shareApp', 'getMeetingContext', 'getUserContext'],
  version: '0.16'
});
```